**I run a department, and I'm planning AI training, tool access and culture change as three unrelated projects. Is that how Anthropic frames it?**

Claude Academy frames it differently. Its resource "Building AI-fluent organizations" names three levers of organizational transformation with AI: the mindsets people hold, the AI-related skills they can use on complex tasks, and the access they have. For leaders building a culture of AI fluency, these levers work as one system. Your three projects correspond roughly to skills (training), access (tools) and mindsets (culture), so in that framing they are parts of a single system and not independent efforts. The resource is part of the collection "Building effective human-agent teams."